**The `model.complete` stub**

A `model.complete` stub answers a Claude Code mod's `$.model.complete` call with a fixed reply, so a test runs no model. This one tests a `/grade` hook that returns `Passed` when the reply starts with `PASS` and `Try again` otherwise:

```typescript
import { expect, test } from 'claude-code/testing'

test('a passing grade is reported', async ($, on) => {
  on('model.complete', () => ({
    value: {
      isAnswered: true,
      text: 'PASS\nNice sentence.',
      usage: { input_tokens: 10, output_tokens: 5, cache_read_input_tokens: 0, cache_creation_input_tokens: 0 },
    },
  }))
  const answer = await $.command.run({ command: 'grade', args: 'The cat sat on the mat.' })
  expect(answer.text).toBe('Passed')
})
```

The hook receives the object under `value` as its reply. Cover the other branch with a second test whose stubbed `text` begins with `FAIL`.